**Q: `org_claude_code_zero_data_retention_disabled` just appeared in our activity feed. What does it mean, and what happens to Claude Code content now?**

That Claude Compliance API activity means a primary owner of the organization disabled zero data retention for Claude Code. As a result, Claude Code content is retained according to the organization's data retention settings, so those settings determine what is kept. The description is specific about both the role involved (a primary owner) and the product affected (Claude Code).

To list such records on their own, filter the activities endpoint by that type:

```
GET /v1/compliance/activities?activity_types[]=org_claude_code_zero_data_retention_disabled
```